**How an MCP Inspector load run ends early: two setups compared**

What survives an interrupted load test depends on where it ran. One setup is the Inspector CLI with `--load-workers <n>`, which spreads a run over `n` child processes. The other is `mcpdo tools/call --load`, which runs inside the mcpdo daemon on a connection that is already open.

| Event | Setup | Outcome |
| - | - | - |
| Ctrl+C | CLI with `--load-workers` | All workers stop, and the merged summary still prints. |
| Ctrl+C | mcpdo | No more calls start, in-flight calls are cancelled, and no summary prints. |
| One worker stops early | CLI with `--load-workers` | The rest are stopped with the same `stoppedEarly` reason. |
| One worker fails outright | CLI with `--load-workers` | The run exits with that worker's exit code (`load_worker_failed`) after the others stop. |
| Connection drops | mcpdo | A summary of what completed prints, with the reason `connection_lost`. |
| Server keeps failing calls while the connection stays up | mcpdo, as in the CLI | The run stops with `consecutive_errors`. |

Ctrl+C is the sharpest difference. Interrupting a multi-process CLI run keeps the numbers gathered so far. Interrupting mcpdo gives them up, because the caller has gone, and in exchange the connection is free immediately.

A dropped mcpdo connection is marked in the summary as `"stoppedEarly": { "reason": "connection_lost" }`. The calls that were in flight at that moment add to `errors`, and their entry under `errorMessages` reads `AbortError: load run stopped: <detail>`. The connection itself comes back with the next mcpdo command, as usual.